**`permissions.additionalDirectories` in `.claude/settings.local.json`**

On Claude Code v2.1.349 or later, a directory listed under `permissions.additionalDirectories` in the project's `.claude/settings.local.json` can supply skills, commands and subagents. The listed directory has to be outside the session's other working directories. Two situations rule this method out: the project isn't in a Git repository, or Git has ever tracked `.claude/settings.local.json`. In either one, pass the directory with the flag instead.

```bash
claude --add-dir ../shared-skills
```